The Skills API on the Claude Platform lets developers upload and version their own skills and then attach them to any request. A skill is a folder of instructions, scripts, and templates that Claude loads only when a task calls for it. Skills run in Claude's code execution sandbox, which leaves the developer with nothing to host. Anthropic says that general availability brought a simpler API for uploading and versioning skills.